**I figured I'd just send my Anthropic API key to read a Managed Agents agent on Amazon Bedrock. Is that how the call authenticates, and where does it go?**

The documented example uses AWS credentials, not an Anthropic API key. For the Get Agent (Amazon Bedrock) endpoint of the Claude API beta, the example request goes to the regional host `https://bedrock.$AWS_REGION.amazonaws.com` and is signed with AWS SigV4 for the `bedrock` service. Three credentials are involved: an AWS access key ID, a secret access key and a session token. The session token travels in the `x-amz-security-token` header. In curl, the authentication part reads:

```bash
--aws-sigv4 "aws:amz:$AWS_REGION:bedrock" \
--user "$AWS_ACCESS_KEY_ID:$AWS_SECRET_ACCESS_KEY" \
-H "x-amz-security-token: $AWS_SESSION_TOKEN"
```

The same `$AWS_REGION` appears in both the host and the signing string.